**Q: How are rows ordered in the asset-comps Main rivals table, and what if the usual first-line drug isn't Level 1?**

The asset-comps skill in Anthropic's anthropics/life-sciences repository sorts competitors into Levels 1 to 4, and this table is built for Level 1. The first row is the subject asset, the drug being analysed, taken from `subject_asset` in findings.json. Level 1 competitors follow, with approved drugs first and the rest by stage, latest first.

If the usual first-line treatment is at Level 2, it gets one row straight after the subject asset's row, labelled "Usual first treatment", with figures from findings.json. Several options still share that single row, which names the others. The treatment stays at Level 2, and other Level 2 drugs stay out of the table.